**I've been away from Claude for a while. Give me the short version of Claude Fable 5.2: what it's good for, and whether it's current.**

Claude Fable 5.2 was released on November 9, 2026, and its status is Active (latest). Its retirement is set for not sooner than November 9, 2027, which marks the earliest possible date and not a scheduled shutdown.

The model is built for demanding reasoning and long-horizon agentic work, meaning tasks that an agent pursues over many steps. Three typical uses show the range: agent sessions that keep going for hours, deep research that unfolds across multiple steps, and analysis that ends in a finished deliverable such as a document, a spreadsheet, or a slide deck. On the Claude API you call it as `claude-fable-5-2`.